# Triage guide: is the fault in the request, the organization, or the key?

When a call under `/v1/organizations/webhooks` fails, ask first whether editing the request can help. Organization webhooks are a beta on the Claude API (header `webhooks-2026-10-07`) that deliver events about an organization to registered URLs, and several of their failures come from outside the request.

## The request

A `url` that doesn't meet the endpoint field rules returns a `400`. The error message explains the problem, so the developer corrects the URL and sends the request again.

## The organization

These conditions fail a well-formed request, and rewriting the payload has no effect.

- **No default workspace: `400`.** Anthropic keeps organization webhook endpoints in the default workspace, and requests are rejected when the organization has none. This shares a status with the URL error, so don't assume that every `400` is a typo.
- **Feature not turned on: `404`.** Anthropic hasn't enabled organization webhooks for the organization. An organization that can't use customer-managed encryption keys, including one with only customer-owned storage, asks its Anthropic account team for access.
- **HIPAA readiness enabled: `404`.** An organization in this state can't use organization webhooks.

## The encryption key

If the default workspace uses a customer-managed encryption key and Anthropic can't use it, requests that need the key usually return a `500`, and the fix belongs to whoever manages the key. Affected endpoints stay enabled and deliveries resume when the key is usable, but events missed in the meantime are dropped for good and call for a catch-up check. If the key was deleted in the key management service, the failures are permanent and the organization can't create another endpoint.